**What a tool `description` should cover on the Claude API**

Within a Claude Messages API tool definition, `description` is the most important factor in tool performance, so it should be extremely detailed. Cover four points:

* what the tool does
* when it should be used, and when it shouldn't
* what each parameter means and how it affects the tool's behavior
* important caveats or limitations

A good description for `get_stock_price` says that the ticker must belong to a publicly traded company on a major US exchange like NYSE or NASDAQ. It adds that the result is the latest trade price in USD and that no other information about the stock or company is provided.